**Q: I'm building a spreadsheet for a repo-fixing agent. What did one try cost on Opus 5.5 and Fable 5.1 at small and large output limits?**

Anthropic's output-cap benchmark, an internal set of about 130 repository tasks with one attempt per task, gives these costs per attempt:

| Model | 16,384-token cap | 64,000-token cap |
| --- | --- | --- |
| Claude Opus 5.5 | $3 USD | $4 USD |
| Claude Fable 5.1 | $8 USD | $13 USD |

The rows are priced differently. Opus 5.5 is at list prices from recorded token counts, and Fable 5.1 is priced as a customer is billed, with a 5-minute prompt cache. Add solve rates to your sheet too, because these costs include failed attempts. Opus 5.5 at `medium` effort solved 57.6% at the lower cap and 75.6% at the higher one.